A market research tool hands long jobs to an agent in Managed Agents and displays progress from the session's events. Sometimes the session goes quiet early, and the tool marks the job complete although the report is half written.

Going idle doesn't show that the work succeeded. In Managed Agents, a turn that a safety classifier refuses comes to an end, and the session goes idle. The session's stream reports this with a `session.status_idle` event, and that event is where the tool detects the refusal. Before marking a job complete, the tool should inspect two fields on it, `stop_reason.type` and `stop_details.type`, and treat the turn as refused if either is `"refusal"`. Streaming refusals are always on in Managed Agents. Support is in beta, for all models, on the Claude API and Claude Platform on AWS.